Migration, for a Claude Enterprise MCP tunnel, refers to two tasks. One is upgrading the release of the tunnel stack, the containers in your network that connect private Model Context Protocol (MCP) servers to claude.ai. The other is leaving the claude.ai research preview. A research preview tunnel can be recognized by its page, which shows a **Beta** badge or **Beta token**, or lacks a **Connect tokens** section.